The cache hit rate is the figure to watch when tuning a prompt caching strategy for the Claude API, and the Claude Console shows it on the Usage page (`platform.claude.com/spending/api-usage`). Good candidates for caching are pieces of content that repeat between requests: system instructions and prompts, large context documents, tool definitions, and conversation history. Caching them gives the highest throughput within existing rate limits, because tokens read from the cache do not count toward the default input tokens per minute limit.